**Q: Claude finished our AI policy draft. Now I have to roll it out to staff, the board and donors. Do I start over somewhere else?**

Stay in the same Claude conversation and send follow-up prompts, one for each audience.

For staff, ask for training slides and handouts with policy highlights, practical examples, common scenarios, and decision trees showing when to use AI and when to escalate to human judgment.

For the board, request a PowerPoint deck that introduces the policy: why AI governance matters, key provisions and their rationale, the implementation timeline, how the policy protects the mission, and how compliance will be measured.

For donors, have Claude draft messaging on data protection, ethical use and mission alignment, with language for annual reports, website FAQs and responses to direct questions.